Where does a tool's JSON schema come from when the Anthropic Python SDK's beta tool runner executes tools for Claude? It is derived from the function itself: the arguments and the docstring are inspected to build it. The function is written with type hints and a docstring, and the decorator that does the inspecting is `@beta_tool`.

```python
import json
from anthropic import Anthropic, beta_tool

@beta_tool
def get_weather(location: str, unit: str = "fahrenheit") -> str:
    """Get the current weather in a given location.

    Args:
        location: The city and state, e.g. San Francisco, CA
        unit: Temperature unit, either 'celsius' or 'fahrenheit'
    """
    return json.dumps({"temperature": "20°C", "condition": "Sunny"})
```